Seven steps carry a Zoom Phone integration from account setup to ongoing upkeep, as the partner-built Zoom plugin for Claude (in anthropics/knowledge-work-plugins) tells it. The account is readied, an OAuth app is installed, the Smart Embed interface is loaded, calls and SMS are started, event data is saved, notes are recorded after the call, and deprecations are tracked. The plugin's phone skill names these stages, in order, Provision, Authorize, Initialize UI, Engage, Persist, Post-call and Operate, and calls the sequence its lifecycle workflow.